After the Claude Compliance API returns `API key has been deactivated.` for a key that was merely disabled, the key's type determines where to turn it back on. If the parent organization is enrolled in Centralized Management and the key works across all organizations, a parent organization owner uses the API keys page of admin.claude.com. A Console Admin API key is restored at `platform.claude.com/keys/admin-keys`, the Claude Console's Admin keys page. For a Compliance Access Key, opening **Organization settings** and then **API** in claude.ai leads to the API settings page.